Saving money on long-horizon coding by making a Claude model work less hard costs solved tasks. On Anthropic's SWE-bench Pro subset, Claude Sonnet 5.5 gave up about 7 points for about 59% of the per-task cost when it ran at `medium` in place of its default `high`. Claude Opus 5.5 went from 95.3% at $0.29 USD per task (`high`) to 92.8% at $0.21 USD (`medium`) and 87.4% at $0.11 USD (`low`), while `xhigh` scored 96.7% at $0.74 USD in a single run. The setting behind these levels is the effort parameter.